Teams that want a client library past its beta stage for calling the Claude API have one in Java, Ruby and Go. March 31, 2025 brought the first stable Java SDK, and on that day the Go SDK left alpha for beta. May 21, 2025 marked the first stable Ruby SDK, after a beta that began on April 9, 2025. One day later, on May 22, 2025, the Go SDK had its first stable release.